**Q: I need Claude's reply to follow my JSON schema. How do I specify that? I also saw `task_budget` in the same object and wondered whether it's related.**

Use structured outputs through the Claude API's `output_config.format` parameter. It takes an object with `type: "json_schema"` and a `schema` field that holds your JSON schema:

```json
{
  "output_config": {
    "format": {
      "type": "json_schema",
      "schema": {
        "type": "object",
        "properties": {"ticker": {"type": "string"}},
        "required": ["ticker"]
      }
    }
  }
}
```

`output_config.task_budget` has a different job: it configures token budget tracking across contexts. Both fields are optional, and the beta `POST /v1/messages/count_tokens` endpoint accepts them. The older top-level `output_format` parameter is deprecated in favor of `output_config.format` and will be removed in a future release.